# "A customer is leaving. Can we hand their EFS workspace to the next one?"

**Situation.** A company on Claude Platform runs a workspace with Enterprise Frontier Safeguards (EFS, in beta) that is linked to Customer A, who holds the bucket and an encryption key. Customer A cancels, Customer B signs up, and an admin proposes to recycle the setup.

**Can the linked customer be swapped?** No. A workspace's customer can be neither replaced nor removed. Running Customer B through the same workspace and user profile would deliver B's safety data to A's bucket and A's key, so the pair must never be reused.

**Will archiving clear the key?** It will not. Attaching a key cannot be reversed, and Anthropic's record of the key stays even when the workspace has been archived and the user profile deleted.

**What about the bucket?** Whether it is on Amazon S3 or Google Cloud Storage, the bucket became tied to your Anthropic organization the first time an attach succeeded.

**What should Customer B get?** Since B has no linked workspace, create a new one for B and move over any traffic B already has. A customer who does have a linked workspace is handled by a different procedure, the one for workspaces already linked to a customer.

**Anything to review before creating B's workspace?** Read what EFS changes for a workspace, and read its rule against protected health information. One of the changes is lasting: Access Transparency is switched on for the workspace permanently.